**A bug report that nobody is free to take**

Sometimes a bug report arrives in Slack with reproduction steps while no engineer is available to pick it up. The team can still get a draft pull request containing the fix, with a link back to the thread. Provided the channel has a code connection like GitHub, one message to Claude Tag in that thread starts the work. It names the repository, lists the steps, and states when the job is done:

```text
@Claude in acme/data-pipeline, reproduce the bug in this thread, fix it, and open a draft PR. Done means CI is green and the PR links back here.
```